Nadia manages client accounts at an agency. Claude posts a nightly project status in her team's Slack channel, and she wants it sent to the channel shared with the client, plus a direct message to her director.

Claude Tag won't deliver either one. The status post is a routine, a job Claude runs on a schedule from a channel. Claude doesn't post a channel job's output into a different channel that is private or externally shared, or into a DM or group DM, and it doesn't message people directly. For an internal audience, Nadia can name another public channel in the same workspace, provided her own channel is public and Claude has been added to the target.

One exception exists for notices. Claude sends a completion or failure notice to whoever set up the routine, when that person's Slack account is connected to their Claude account.